Building dashboards, planning tables, tasks and workflows in Cube from Claude corresponds to the tools `create_dashboard`, `create_planning_table`, `create_task` and `create_workflow`. Additions to the financial model correspond to `create_dimension`, `create_formula` and `create_tag`, while `duplicate_scenario` and `initiate_import` cover copying a scenario and starting an import. Together these nine make up the creation and action tools of the Cube MCP server in the Claude marketplace's Cube Software listing.